**Laying out memory for a build too big for one session**

When several agent sessions will share one software project, notes jotted down at random along the way are the approach to avoid. The alternative is to devote the first session to preparation. That session defines the scope in a feature checklist, starts a progress log, and records a pointer to whatever startup or initialization script the project requires, all ahead of substantive work. With Claude's memory tool, which persists files under `/memories`, this first step is the initializer session of the multisession software development pattern.